**Q: I'm using `anthropic_beta_agent` in Terraform. If I don't want to exclude anything under `server_tool_results`, I can just leave the `except` list empty, right?**

No, an empty list is rejected. In the Anthropic Terraform provider's `anthropic_beta_agent` resource, `web_fetch.url_sources.server_tool_results.except.tools` names the tools whose results do not contribute URLs that the agent may fetch. The list must have between 1 and 128 entries, and each entry needs a different name. To leave out no tool's results, choose "all" instead, which is also the default for `server_tool_results`.

```terraform
# Exclude nothing
server_tool_results = { all = {} }

# Exclude results from web_fetch
server_tool_results = { except = { tools = [{ name = "web_fetch" }] } }
```